**Our support team shares a few workstations under one computer login. Each person has their own work account for Claude, so their chats stay separate in Claude Desktop, correct?**

They don't stay separate. In an Enterprise Admin Console deployment, members who share a computer login see each other's conversations in Claude Desktop. Having individual work accounts in your Claude organization doesn't remove the need for individual logins on the computer. Give each user their own computer login, and do it before the first user signs in. For your support team, that means replacing the single shared login on each workstation with a separate login for every person who will use the app there.